Three platforms let a developer choose between a direct request and a managed agent when Claude needs to read URLs, with no restriction on the model. They are Claude Platform on AWS, Claude Models on Google Cloud (Anthropic managed) and the Claude API. On each of them, the web fetch tool has the status Available for all models in the Messages API, and the same status for all models in Managed Agents.